**Song titles that break the sheet-music importer**

A sheet-music library names each PDF after the piece it contains. Most uploads to Claude go through, but `Who Is Sylvia?.pdf` and `Suite: Prelude/Allemande.pdf` are refused with status 400.

The Files API on Claude Platform checks file names against two rules. The name must be 1 to 255 characters long. It also must not contain `<`, `>`, `:`, `"`, `|`, `?`, `*`, `\`, `/`, or Unicode characters 0–31. Breaking either rule gives a 400 invalid file name error. The question mark sinks the first title, and the colon and slash sink the second.

A small Python function can clean names before upload:

```python
FORBIDDEN = set('<>:"|?*\\/')

def safe_name(name):
    cleaned = "".join(
        "_" if c in FORBIDDEN or ord(c) < 32 else c for c in name
    )
    return cleaned[:255] or "untitled"
```

Files can't be renamed after upload, so the name should be right the first time.